Four kinds of failure in an Android app built on the Zoom Video SDK are grouped together in one checklist: a token that is invalid or a join that fails, local video or audio that never starts, tiles for remote participants that stop updating, and a build that breaks once the SDK has been upgraded. That checklist is "Android Common Issues", part of the partner-built Zoom plugin for Claude, which helps plan, build and debug Zoom integrations and is kept in Anthropic's knowledge-work-plugins repository on GitHub.